The plugin root is a Claude Code plugin's own top-level directory, the one you pass to the `--plugin-dir` flag. Every kind of component has a fixed location beneath it: skills, agents, hooks, and MCP servers each go in their assigned place. You add only the directories you use, so a plugin with a single skill needs no agent or hook directories. In this command, `./my-first-plugin` is the plugin root:

```bash
claude --plugin-dir ./my-first-plugin
```